**`execute(context, name, input)` in a browser toolset driver**

`execute` is the hook a driver for `browser_toolset_20260801` (Anthropic Python SDK, used through `client.beta.messages`) can override. Call `super().execute(...)` to run code around every call, or skip `super()` to forward every call to a remote browser. It runs after `url_policy`, `file_policy` and `confirm`, so nothing checks an input you change there. Overriding it marks every member tool as served: the model is offered all members that are on by default, and you turn off those you don't serve in `configs`.

```py
class MyBrowser(BetaAbstractBrowserToolset20260801):
    def execute(self, context, name, input):
        print("calling", name)
        return super().execute(context, name, input)
```